A research notebook product lets analysts chat with Claude about lengthy market reports. Its home-made router flips the request's top-level `output_config.effort` between `high` and `low` on each call, and the developer notices that prompt cache reuse has dropped.

Changing the top-level value between requests can invalidate all or part of the cache. The preferred approach on the Claude API is per-message effort, a beta feature on select models such as Claude Opus 5.5. The router keeps the top-level value fixed and appends a message when the level should change:

```python
{"role": "system", "content": [], "output_config": {"effort": "low"}}
```

Everything ahead of that message is left unchanged, so the cached prefix, meaning the start of the request that was cached earlier, still matches. Requests need the `mid-conversation-output-config-2026-07-01` beta header, and the message stays in place on later calls.